**Why a bucket parser must change after a Claude Enterprise analytics migration**

Code that walks chronological buckets, expects empty ones, sees no more than 100 groups in each and treats `limit` as a bucket count was written for the legacy Claude Enterprise `usage_report` or `cost_report`. Parsing the newer format means reading a ranked list of rows, one for each combination with data, sorted according to `order_by` and paged with `limit` as a row count. Times come from the row's `starting_at` and `ending_at`, dimensions from `group`, and numbers from `usage` or `cost`. That row format belongs to the Usage and Cost Analytics API, currently in beta.